Counts taken on `claude-opus-4-6` should not be reused when planning for `claude-opus-4-7`. Identical text yields approximately 30 percent more tokens on Claude 4.7 and later models, and on Claude Mythos Preview, than on earlier models. That percentage is approximate and shifts with the content and the shape of the workload, which is why recounting with `messages/count_tokens` against the intended model is the recommended step. The cause is the newer tokenizer that those models use.